**We already have JSON Schemas for all our tools and don't use Zod or Pydantic. Does that rule out the Claude SDK tool runner?**

It doesn't, because neither library is required. The tool runner (beta) is the SDK helper that handles the agentic loop: it calls the Claude API, executes the tools Claude requests, and feeds results back until Claude stops calling tools. In TypeScript, `betaTool()` accepts raw JSON Schema. In Python, `@beta_tool` accepts it too. The other SDKs with a runner (Java, Go, Ruby, PHP and C#) work with plain structs, maps or classes.

Your existing schemas are therefore no reason to hand-write a manual loop, and the runner remains the default for a custom-tool agent on the Messages API.